`ZoomMtg.join({...})` is the call that carries a tracking ID in Client View of the Zoom Meeting SDK for Web. A tracking ID identifies a user across sessions. The Zoom plugin's Meeting SDK Web reference, in Anthropic's knowledge-work-plugins repository, passes `trackingId` with the same fields it uses for Component View: `sdkKey`, `signature`, `meetingNumber` and `userName`.

```javascript
ZoomMtg.join({
  sdkKey: SDK_KEY,
  signature: signature,
  meetingNumber: meetingNumber,
  userName: 'User Name',
  trackingId: 'your-tracking-id-here'
});
```